**Q: Turf plugin prerequisites? Do I install an engine separately?**

There's no separate engine to install. The Turf plugin, which brings the OpenTofu-based infrastructure-as-code tool Turf to Claude Code, needs Node 18 or later on macOS or Linux, and nothing else. The first time it starts, it downloads Turf. After that, the engine starts on demand. The Turf component included with the plugin runs on your own computer, which fits its description as a self-hosted tool. In practice, check two things before adding it: that your operating system is macOS or Linux, and that your Node version is 18+.